Version 2.0 of Anthropic's Sales plugin works across CRMs (customer relationship management systems) and email providers. Its skills read the stages and fields of the user's own CRM instead of assuming one vendor's setup. They behave the same on Gmail or Outlook, and the same on Slack or Teams. No settings file is needed; when a skill cannot find something, it asks once.